**What makes the Claude API pause a turn and hand back a resumption token?**

*Is Resumable Messages triggered only by `max_tokens`, or are there other stop conditions?*

Hitting `max_tokens` is one of three. With Resumable Messages, a beta feature, enabled on a request, the API can pause the assistant turn and return a resumption token when the response:

- stops at `max_tokens`,
- stops at the server timeout, or
- stops with `pause_turn`.

The token lets a later request pick the turn up: you send it back along with the complete content blocks, and Claude proceeds from where it stopped. Treat the token as possible, not certain, because the feature is meant for long responses and a short one might get none.